**Q: If we delete a user group that has a Claude Code managed-settings profile assigned to it, does the assignment keep working? And how would I spot this later?**

It stops working. Once a group with an assigned Claude Code managed-settings profile is deleted, that profile no longer applies through that group.

The Claude Compliance API records the event in its activity feed under the type `org_claude_code_managed_settings_assignment_deactivated`. Note the singular "assignment": the similarly named `org_claude_code_managed_settings_assignments_updated` is a different activity, which records the replacement of the ranked list of group-to-profile assignments. To find deactivations caused by group deletion, filter the feed:

```
GET /v1/compliance/activities?activity_types[]=org_claude_code_managed_settings_assignment_deactivated
```

The record includes an `actor` and identifies the deleted group and its profile.